Marcus, a technical lead, must sign off on one design for an insurance ticket router before launch. He has three prototypes, and an old internal checklist tells him to pin the sampling settings.

The Claude Cookbook classification guide's production recommendation is RAG with chain-of-thought for the best accuracy. RAG (retrieval-augmented generation) inserts the 5 most similar labeled tickets into the prompt, and chain-of-thought has Claude reason in `<scratchpad>` tags before giving the `<category>`. This design reached 95.59% in the guide's recorded run with Promptfoo, an open-source evaluation toolkit, on `claude-haiku-4-5`.

On current Claude models, sampling stays at its defaults, since they do not accept `temperature`. The Python SDK call, where `prompt` holds the categories, ticket, examples and reasoning instructions, sets no sampling parameter:

```python
response = client.messages.create(
    messages=[{"role": "user", "content": prompt}],
    stop_sequences=["</category>"],
    max_tokens=4096,
    model="claude-haiku-5-5",
)
```